**Q: Where in the AWS world do I look up the identifier for Claude Sonnet 5.6? I assume it's account- or region-specific on Claude Platform on AWS.**

There is no AWS-specific identifier to find. The `model` value on Claude Platform on AWS is the ID that the first-party Claude API uses, so Claude Sonnet 5.6 is `claude-sonnet-5-6`. Others follow suit: `claude-fable-5-2` for Claude Fable 5.2, `claude-opus-5-6` for Claude Opus 5.6 and `claude-haiku-5-5` for Claude Haiku 5.5. Bedrock-style ARNs and `anthropic.` prefixes aren't used. With the beta Python client:

```python
from anthropic import AnthropicAWS

client = AnthropicAWS()
message = client.messages.create(
    model="claude-sonnet-5-6",
    max_tokens=1024,
    messages=[{"role": "user", "content": "Hello!"}],
)
```

Region and workspace are client settings, read from `AWS_REGION` and `ANTHROPIC_AWS_WORKSPACE_ID`.